**Q: My feature requests tend to leave holes that only bite me later. What sort of gaps does Anthropic's Feature Development Plugin check for before designing anything?**

That check happens in Phase 3 of the `/feature-dev` workflow, Clarifying Questions, whose goal is to fill in gaps and resolve all ambiguities. The phase reviews two things, the findings from exploring the codebase and your feature request, and it identifies the aspects that are underspecified. The plugin's README lists five: edge cases, error handling, integration points, backward compatibility and performance needs. In its OAuth example, two of the resulting questions are "Replace current auth or add alongside?" and "How to handle OAuth failures?"